**The context gap**

The "context gap" is the term Anthropic's agentic coding guide uses for the problem of vague reports to an AI tool such as Claude Code. Statements like "This isn't working" or "The button is too big" give the AI nothing to work with. The guide says such descriptions lead to wasted iterations and frustrating debugging sessions. It suggests erring on the side of over-sharing context with Claude and providing clear, actionable feedback.